Amina, a developer at an online bookshop, is writing a short internal guide for colleagues who will ask Claude to check the shop's site for trackers and adjust its consent notice. She wants the guide to give the exact tool names so that they recognize them.

The shop uses the iubenda plugin for Claude, whose tools include these three groups:

```
Scan:    start_scan, get_scan
List:    list_sites, list_pcp_services, list_site_pcp_services
Update:  update_cookie_solution
```

The two scan tools are `start_scan` and `get_scan`; the plugin's listing describes a cookie scanner that finds trackers and third-party services on a live site. Three listing tools begin with `list_`, and the update tool is `update_cookie_solution`. Amina puts all six names in her guide, spelled exactly as the plugin gives them.